Marta works at an events company where each conference gets its own common area in Zoom Team Chat. She wants a script that sets one up, looks it up later, changes its settings and removes it when the event is over.

These areas are shared spaces, and the Team Chat reference in the partner-built Zoom plugin for Claude lists five Zoom Team Chat API operations for that life cycle:

```
GET    /chat/spaces            listSharedSpaces
POST   /chat/spaces            createSpace
GET    /chat/spaces/{spaceId}  getASharedSpace
PATCH  /chat/spaces/{spaceId}  updateSharedSpaceSettings
DELETE /chat/spaces/{spaceId}  deleteSpace
```

On `/chat/spaces`, `GET` lists shared spaces and `POST` creates one. Once Marta's script is working with a particular space, it uses `/chat/spaces/{spaceId}`, where `GET` gets that shared space, `PATCH` updates its settings and `DELETE` deletes it.